**A second place that can restrict migrated folders**

Leaving `allowedWorkspaceFolders` out of the policy or profile isn't always enough to avoid folder limits when Claude Desktop users migrate to Claude Enterprise. An organization-level list can restrict the migration just as the key does. Administrators who withhold the key should therefore wait until every user has completed the move before selecting **Allow only the folders on the list** or disabling the control. That control is **Allow workspace folders**, found in **Organization settings > Capabilities**.